When a florist's wholesale account is approved mid-chat, the ordering assistant on Claude Opus 5.5 needs its `place_order` tool to accept a bulk-quantity field. The name must stay, because the back end dispatches on it. Overwriting the schema in the `tools` array invalidates the reasoning produced so far.

Preserved thinking records the tools in every `thinking` block's `signature` and requires a match when the transcript is replayed, so rebuilding a same-name tool's description or schema is an edit. Exactly one append-only route exists for such a change: the `inline-tools-2026-09-15` beta. Under it, a `tool_addition` carries the new definition for the same-name tool, and what was sent earlier stays as it was.

Outside that beta the florist's developer has no append-only same-name change. The remaining choices are keeping the first-sent definition for the whole conversation or offering the changed text under a new name.